Zapia, the messaging-based AI commerce assistant from the startup BrainLogic, is the subject of an Anthropic customer case study that reports three headline results from using Claude on Google Cloud. The service grew by 2.5 million users across Latin America in its first year. More than 90% of its user feedback was positive. Its message volume reached hundreds of thousands of messages per hour.